**Q: I always thought Required meant every member gets the plugin, no exceptions. But someone in our Claude Enterprise org doesn't have one that's Required org-wide. How?**

Check their user groups. On Enterprise, the availability you choose for a group replaces the organization-wide setting for that group's members, even when the group's setting is stricter. A member whose only group is set to **Not available** doesn't get the plugin, although it's **Required** for the organization. The override also runs the other way: a plugin that's **Not available** organization-wide can be **Installed by default** or **Required** for a group. For a member in several groups with different settings, the most permissive of those settings applies. Group settings are under **Group access…** in the plugin's menu.